A hardened or programmatic-access MCP tunnel deployment is covered by the "Deploy with Docker Compose" and "Deploy with Helm" guides, where Claude is told to send users once their local-testing tunnel is set up. At that point Claude also warns that `.env` in the deployment directory, set to chmod 600 and gitignored, holds the tunnel token as a live secret, and recaps the directory, routes, tunnel domain and exact server URL. These closing instructions belong to `/create-docker-mcp-tunnel` in the mcp-tunnels plugin.